**Q: Same name, different people. How do I stop Claude from merging them during entity dedup?**

Send a description along with each name. In the Claude Cookbook knowledge graph guide, the extraction step (run on `claude-haiku-5-5`) writes a one-sentence description for every entity, grounded in the document it came from. The entity resolution step (run on `claude-sonnet-5-5`), which clusters name variants into canonical entities, receives those descriptions as disambiguation context.

Take "Armstrong — first person to walk on the Moon" and "Armstrong — jazz trumpeter". The names are identical, but the descriptions show two people who should not merge. The resolution prompt makes this explicit with the instruction: "Use the descriptions to avoid merging entities that merely share a name."